Comparing treatment with control samples in R ends in a `results` call whose contrast names the `condition` factor and those two levels. Reaching it takes a count table read by `read.delim`, a `coldata` data frame, and a dataset made from `round(counts)` with the design `~ condition`. This DESeq2 sequence is the downstream pattern for nf-core/rnaseq 3.22.2 in the nextflow-development skill of Anthropic's Bio-Research plugin.

```r
library(DESeq2)
counts <- read.delim("salmon.merged.gene_counts.tsv", row.names=1)
coldata <- data.frame(
    condition = factor(c("control", "control", "treatment", "treatment"))
)
dds <- DESeqDataSetFromMatrix(countData = round(counts), colData = coldata, design = ~ condition)
dds <- DESeq(dds)
res <- results(dds, contrast = c("condition", "treatment", "control"))
```